# Choosing Between Allow and Block Entries to Control HTTP Methods in Claude Tag

In the Claude Tag API (beta, Claude Enterprise organizations only), each domain entry in a Bundle pairs a required `match` object, which selects requests, with a required `action` object. The action is `{"type": "allow"}` or `{"type": "block"}`. The `methods` list inside `match` accepts `GET`, `HEAD`, `POST`, `PUT`, `PATCH`, `DELETE` and `OPTIONS`. Which kind of entry to add depends on the goal.

**You want to admit a few methods.** Add an allow entry that names the host and lists them. This doesn't shut out the rest in every case: another method still passes if a credential or a second allow entry matches it.

```json
{
  "match": {"hosts": ["tickets.example.com"], "methods": ["GET", "POST"]},
  "action": {"type": "allow"}
}
```

**You want only `GET`, `HEAD` and `OPTIONS`.** Add an allow entry and omit `methods`, since those three are its default. Omitting `ports` gives `443`, and omitting `path_patterns` gives every path.

**You want to stop specific methods.** Add a block entry that lists them, such as `["DELETE"]`. It blocks nothing beyond the list.

**You want to stop every method.** Set `methods` to `null` in a block entry. Writing out all seven names is a different rule, because a method such as `PROPFIND` stays unblocked. A newly added block entry that omits `methods`, `ports` and `path_patterns` also covers every method, port and path.

**You want to admit every method.** Send `"methods": null` in an allow entry. The same value works for `path_patterns`. It doesn't work for an allow entry's `ports`, which must be a list; only a block entry can use `null` there to match every port.